A podcast summarizer has used the Claude API for a year, and its team has just added its own encryption key. The developer writes in her notes that everything, old and new, is now under that key. A colleague asks about last spring's data and about cached content.

Her note needs three exceptions. Customer-managed encryption keys (CMEK) on Claude Platform do not cover existing data written before the key takes effect. They also don't cover data that isn't at rest, or data with a time to live (TTL) shorter than 24 hours, such as cache. All three categories are encrypted with Anthropic's key. The corrected note says that last spring's data and the cache are under Anthropic's key, and it marks the moment the key took effect as the start of coverage.